A quality engineer at a machining plant has a rejected batch of housings. The evidence is scattered across sensor logs, gage readings, repair records and old tickets, and she wants one investigation that uses all of it.

The root-cause-capa skill does this job. It belongs to the Claude for Manufacturing plugin in Anthropic's anthropics/claude-plugins-official repository on GitHub. The skill reads sensor history, inspection measurements, maintenance records and prior tickets onto one verified timeline. It runs its pattern checks in code rather than by eye, then proposes ranked candidate causal chains. Each chain carries the evidence for it, the evidence against it, and the test that would confirm or kill it. The skill also drafts the 8D, the corrective action report.

The plugin's README describes it as a reference implementation that is not actively maintained or monitored and is provided AS IS, without warranty.